Anthropic Support is the recovery route for an organization that uses single sign-on (SSO) with a Claude Team plan, Enterprise plan or Claude Console and has lost admin access. It applies when none of the organization's Owners or Admins can sign in. The request should be sent from the email address of an Owner or the Primary Owner, after which Support verifies ownership of the organization and helps restore access.